Writing a credential encryption key into the YAML settings file stops a self-hosted Claude Managed Agents server from starting. This holds for the current key and for keys being retired in a rotation, because both must come from the environment. On a server that uses PostgreSQL, the current key (base64 text of 32 random bytes) goes in `CMA_STORE__CREDENTIALS_ENCRYPTION_KEY`, which the Docker Compose and Kubernetes installs fill in. Older keys that are still needed for decryption go in `CMA_STORE__CREDENTIALS_ENCRYPTION_KEYS_RETIRING`, a setting that depends on the current key being present.